No AWS credentials, and no plans to get any: that's the position of the product owner for a dry-cleaning pickup app. He is an Organization Admin in the Claude Console, while an infrastructure engineer in another office handles the cloud account.

The work splits between them without trouble. They are setting up customer-owned storage on Amazon S3 for Enterprise Frontier Safeguards (EFS, in beta), which keeps a workspace's Sealed Safety Data in their own bucket. He opens the **Connect storage** dialog, enters the bucket's details, and takes the setup file and its commands from the **Create in AWS** step. He sends both to the engineer, who runs the file in AWS. When she reports that she has finished, he clicks **Test setup**.

He also keeps a saved copy, because the Claude Console doesn't show the file or commands after the test passes.